MCP connector is the beta Claude Platform feature that takes the client out of a Model Context Protocol (MCP) integration. The Messages API connects to remote MCP servers itself and gives Claude access to their tools, so the developer does not implement a separate MCP client. Its scope has one firm boundary: out of everything the MCP specification defines, tool calls are the only feature currently supported.